**Q: I'm writing an internal cheat sheet for Claude refusal retries. The class name is the same in every SDK, right?**

A: It isn't. The client-side refusal fallback middleware (beta), which retries refused requests on other models, is named differently in each Claude SDK, so list all seven:

| SDK | Name |
| --- | --- |
| C# | `BetaRefusalFallbackHandler` |
| Go | `betafallback.BetaRefusalFallbackMiddleware()` |
| Java | `BetaRefusalFallbackInterceptor` |
| PHP | `RefusalFallbackMiddleware` |
| Python | `BetaRefusalFallbackMiddleware` |
| Ruby | `Anthropic::BetaRefusalFallbackMiddleware` |
| TypeScript | `betaRefusalFallbackMiddleware()` |

Watch the details: C# calls it a handler, Java calls it an interceptor, PHP has no `Beta` prefix, and TypeScript begins with a lowercase `b`. Rust and the `ant` CLI need no row, because they don't have the middleware.